A researcher on a shared compute cluster keeps her home directory, including her Claude Code installation, on network storage. Halfway through a long refactoring session the program exits and her shell prints `Bus error`. Earlier that afternoon she had upgraded Claude Code from another machine that mounts the same storage.

One cause of `Bus error` in a running session is that Claude Code could no longer read its own executable file from disk. That can happen when the file is truncated, or deleted on network storage, while the session is still running. To continue working, she starts a new session.

Because her installation lives on network storage, she should also follow Claude Code's "Install on network storage" procedure. It keeps upgrades from removing a binary that running sessions still need.